`supplier-escape-to-alternate-source`, a chain in Anthropic's Claude for Manufacturing plugin, records three timestamps, each written by a different skill:

| Stamp | Written by | On |
|---|---|---|
| `escape_detected_at` | `ncr-writeup`, when containment first places parts at or past a customer | `ncr.md` |
| `determination_made_at` | `root-cause-capa`, when the supplier-caused flag is raised | `supplier-caused-flag.md` |
| `rfq_issued_at` | `supplier-quote-request`, when the RFQ (request for quotation) package goes out | Its own sourcing record |